**A structured result that comes back empty**

Lena extracts line items from long supplier catalogs into typed objects. On the largest catalogs her code crashes when it reads a property of the parsed result, even though she enabled automatic continuation of cut-off replies.

She uses the beta `betaAutoResumeMiddleware` in the Anthropic TypeScript SDK, which resumes turns that stop early up to limits such as `maxResumes`. Resuming can end before the answer is complete. If the answer is still cut off when resuming stops, `parse()` gives a `parsed_output` of `null`, and so does a stream's `finalMessage()`. The exception is when a complete text block came before the one that was cut off.

Her code should allow for `null` on the message returned by `client.beta.messages.parse()`:

```ts
if (message.parsed_output === null) {
  console.log('The answer may be cut off');
}
```

She can then revisit her resume limits for large catalogs.